**Show me the smallest way to print the status code of every Claude request my Rust client makes, set up once.**

Middleware, meaning code that runs around each request, handles this in the Anthropic Rust SDK (beta). Give `middleware::from_fn()` an async closure with two arguments, `request` and `next`. Inside it, `next.run(request).await?` passes the request along and produces the response, which the closure hands back as `Ok(response)`:

```rust
let log = middleware::from_fn(async |request, next| {
    let response = next.run(request).await?;
    println!("{}", response.status());
    Ok(response)
});
let client = ClientBuilder::from_env().middleware(log).build()?;
```

The builder's `middleware()` method attaches it to the client, so the closure runs for each request that this client sends. Code placed before `next.run()` runs ahead of the request.